**Steps to connect GitHub to Claude Code cloud sessions from the terminal**

*I'm already authenticated in Claude Code with my API key, so I can go straight to `/web-setup`, right?*

No, API key authentication doesn't count. You need to be signed in with a claude.ai account. Run `/status` in the Claude Code CLI and check that the **Login method** row shows a claude.ai account.

First, authenticate the GitHub CLI in your shell if you haven't already:

```bash
gh auth login
```

Next, run `/login` in the Claude Code CLI and sign in with your claude.ai account. People already signed in that way skip this step. Finally, run:

```text
/web-setup
```

Confirm the prompt to send your `gh` token to your Claude account. On Team and Enterprise plans, the command requires an Owner to turn on Quick setup.